**I do everything from a terminal. Can the AWS half of Claude's customer-managed key setup be done in one command?**

Yes, once the policy is on disk. Save the key policy for your Claude customer-managed encryption key (CMEK) as `key-policy.json`, with your AWS account ID and Anthropic organization ID filled in. Then create the AWS KMS key with the AWS CLI:

```bash
aws kms create-key \
  --region <REGION> \
  --description "Anthropic CMEK" \
  --key-usage ENCRYPT_DECRYPT \
  --policy file://key-policy.json
```

Put the key's region in place of `<REGION>`. Any AWS commercial region is accepted, and `us-east-2` has the lowest latency. You need the `kms:CreateKey` and `kms:PutKeyPolicy` permissions in AWS. Copy `KeyMetadata.Arn` from the output, since that ARN is what gets entered when the key is added in Claude.